The chief operating officer of an established healthcare firm has been asked by her board how long it could take to put an AI assistant in front of every employee, and how many would use it. She looks for a regulated company of real age to compare against. Anthropic's customer Q&A with League supplies one case. League, a 12-year-old regulated healthcare company that builds software for health plans and providers, went company-wide on Claude Enterprise in under a quarter. The Q&A reports 98% Claude adoption at League, up from 80% when the company-wide rollout began. The starting point matters for her comparison: adoption already stood at 80% at the outset, so these figures describe one company's move from high use to nearly complete use.